Doubling the budget is the wrong response when each extra ad dollar is buying less. The alternative has three parts: a capped raise (20% at most in the sample), two weeks of watching cost per lead, and thresholds set in advance. Holding under the lower threshold permits another raise, while crossing the higher one means new creative is a better use of effort than new budget. This is the "good" example for saturating campaigns in the gotchas file of Anthropic's ad-manager skill, in the Small Business plugin.